**Q: My understanding is that SCIM-provisioned RBAC Groups in the Claude API only block adding people, so I can still take someone out with a DELETE. Is that right?**

No, the restriction covers removal too. For groups provisioned by an identity provider (source type `"scim"`), membership cannot be modified via the API, and that warning is attached to the remove endpoint just as it is to the add endpoint.

The beta endpoint itself is Remove RBAC Group Member, which removes a User from an RBAC Group:

```
DELETE /v1/organizations/rbac_groups/{rbac_group_id}/members/{user_id}
```

Two values go in the path: `{rbac_group_id}` names the group, and `{user_id}` names the User being removed from it.